Two roles take part in connecting an AWS account or Google Cloud project to Anthropic so that end customers' user profile IDs are recognized on its Claude requests. After an organization admin or owner begins the process in the Verification Portal, a person able to manage IAM in the cloud account or project carries out the instructions the portal gives. Verification is then finished in the portal by whoever began it. Success is confirmed when the account or project displays as **Linked**.